Screening questions can be created, retrieved and archived from Claude with `create_question`, `get_question` and `archive_question`, while `add_job_question` adds a question to a job. A job can also receive a skill or trait through `add_job_skill_or_trait` and an interview kit through `add_job_interview_kit`. Looking up a job or its pipeline uses `get_job` or `get_job_pipeline`. The plugin offering these tools in the Claude marketplace is Teamtailor.